**Q: If an initiation report passes seven of the eight final checks in the initiating-coverage skill, can it ship?**

A: No. The skill's quality checklist (equity-research plugin, anthropics/financial-services) says: "If ANY item fails, DO NOT DELIVER. Go back and fix." The eight pre-delivery items are:

1. Both the DOCX and XLS files have been created.
2. The DOCX is 30-50 pages.
3. It embeds 25-35 actual PNG/JPG charts.
4. It includes 12-20 comprehensive tables.
5. It runs 10,000-15,000 words.
6. A test of 3-5 hyperlinks shows that all work.
7. Ten spot-checked numbers match between the DOCX and XLS.
8. Page 1 carries the "INITIATING COVERAGE" header.